**We call the Claude API with an API key. I assumed the Compliance API's Activity Feed would show me every prompt and reply from that app. Where are they?**

They aren't there, for two separate reasons. First, the Activity Feed is a log of resource events, meaning who did what and when. It never holds prompt text or model responses.

Second, the kind of workload matters. Claude Console workloads, and Claude API workloads that authenticate with an API key, expose no message content through the Compliance API. You will see their administrative and resource events in the Activity Feed, but you cannot fetch their conversations. One exception exists: flagged messages that the Safety Cases API returns. Beyond those, the text your app sends and receives is outside what the Compliance API serves.